Endpoint options on Claude Models on Google Cloud (Google managed) vary by model. Starting with Claude Sonnet 4.5, Claude Haiku 4.5, and Claude Opus 4.5, the platform offers global endpoints together with multi-region endpoints, which route dynamically within a geographic area. Regional endpoints are offered for Claude Sonnet 4.6 and earlier models. Compared with a global endpoint, both the multi-region and the regional type include a 10 percent premium.